**Decision guide: unlink first, or just ask for approval again?**

In Linked billing, part of the Claude Platform OAuth beta, a customer approves your app and a connection ties their Claude organization to their user profile. When that customer needs to be linked again, two questions settle the procedure.

**Has the connection already ended?** If the profile reads **Unlinked**, nothing remains to unlink. Send the customer to approve again with the existing user profile; a new one would split their usage history.

**If it is active, does it have a refresh token?** It has one when the customer approved the `offline_access` scope.

| Active connection | What to do |
| --- | --- |
| No refresh token | Leave it linked. A new approval with the same `scope` gives you a new access token. |
| No refresh token, and an access token leaked | Unlink first, then get approval. Approving again doesn't revoke the leaked token. |
| Has a refresh token, even one you lost | Unlink, then have the customer approve again. |

For a connection with a refresh token, relinking is called for when you lost the refresh token, when it leaked, when you lost the response of the code exchange, or when the token nears its 1-year expiry. It is also needed when you changed the operator service account and you use this customer's OAuth tokens.

A failed refresh is one more trigger: either the refresh returned `invalid_grant`, or a failure made you stop refreshing the customer. In that case, rule out a suspension and a cause on your own side before you relink.